**Q: What does one action log entry contain in the email-agent demo (anthropics/claude-agent-sdk-demos)? I assumed it was just an ID and a timestamp.**

It holds more than that. Under the demo's v2 actions design, where actions are one-click buttons in the chat, an execution entry has `timestamp`, `instanceId`, `templateId`, `sessionId`, `params`, `result`, `duration` and `error`. The `result` object carries `success`, `message` and `data`. A successful run looks like this:

```json
{
  "timestamp": "2025-01-06T10:30:45.123Z",
  "instanceId": "act_abc123",
  "templateId": "send_email",
  "sessionId": "session_xyz",
  "params": {
    "to": "vendor@acme.com",
    "subject": "Payment Reminder",
    "body": "..."
  },
  "result": {
    "success": true,
    "message": "Email sent successfully",
    "data": { "messageId": "msg_456" }
  },
  "duration": 1250,
  "error": null
}
```

Here `error` is null because the action succeeded. Notice that the action's parameters are written into the log file too, including the email's `to`, `subject` and `body`.